**Q: A colleague left a shared computer logged in to claude.ai. As far as I know, the only way to kick them out via API is to delete them and re-invite. Is that right for Claude Enterprise?**

No, you can skip the removal. The Admin API has a beta endpoint that signs a Claude Enterprise member out everywhere and leaves their membership in place:

```
POST /v1/organizations/users/{user_id}/sign_out
```

Compare that with the call you had in mind, which removes the person from the organization:

```
DELETE /v1/organizations/users/{user_id}
```

Pick sign-out when the person should stay a member, as your colleague should, and `DELETE` when they should no longer belong. Both are member write operations, so both need an Enterprise Admin API key with the `write:members` scope.